**`Read` tool input in a Claude Code PreToolUse hook**

`Read` is Claude Code's tool for reading file contents. A PreToolUse hook, which Claude Code runs before a tool call, finds the call's arguments in `tool_input`. The string `file_path` gives the absolute path of the file to read. Two optional numbers narrow the read: `offset` is the line number to start from, and `limit` is the number of lines to read.

```json
{
  "hook_event_name": "PreToolUse",
  "tool_name": "Read",
  "tool_input": {
    "file_path": "/path/to/file.txt",
    "offset": 10,
    "limit": 50
  },
  ...
}
```